Blackthorn Forge MCP, the MCP server through which Claude works on Blackthorn event records in Salesforce, guards every write, according to Blackthorn. A delete requires an explicit confirm flag. The server also resolves event names to Salesforce IDs on the user's behalf, and Blackthorn states that it never asks for a raw record ID or echoes internal field names into chat.